**How to get an accounting firm ready to use NumbersGame Ramp**

NumbersGame Ramp is a Claude marketplace plugin that shows a client's Ramp data in Claude next to that client's QuickBooks Online or Xero books. Its listing sets out what a firm needs in place.

1. **Have a Numbers Game account with the Ramp integration switched on.** An account alone does not meet the requirement; the integration must be on.
2. **Connect a Ramp business to a company.** This is the second stated requirement, and the rule is one Ramp entity per company.
3. **Get the client's approval.** The client's Ramp admin approves read-only access, and does so on Ramp's own consent screen. Every client's admin approves for that client.
4. **Repeat for other clients under the same login.** The plugin is built for firms with many clients, so one Numbers Game login covers all the client businesses that the firm connects.
5. **Add the plugin.** The marketplace page carries an "Add to Claude" link.

The plugin lists 16 tools. Two of them are named for listing businesses and entities: `list_ramp_businesses` and `list_ramp_entities`. The rest begin with `ramp_`, among them `ramp_find_unsynced_bills`, `ramp_explain_unsynced`, `ramp_find_problems` and `ramp_spend_summary`.

The connection need not be permanent, because the firm can disconnect the access at any time.